The `Prompt cache (main)` line in Claude Code's `/usage` (v2.1.251 or later) takes its counts from the cache token fields in the API's responses. Because of that, it works on every provider and gateway. The numbers describe the main conversation only, not subagents. Status line scripts can read the same numbers from the `prompt_cache` object.